Working from a handwritten note, a junior paraplanner has only part of a fund's name and no idea which version of it her colleague meant. She worries that a lookup will pick one for her and that she will copy details for the wrong fund.

The Franklin Templeton Funds and Insights connector handles this case by offering choices. According to its Claude marketplace listing, when a fund name is ambiguous the connector returns candidates "so you can select the intended fund and share class before continuing." A share class is one of the versions in which a single fund can be offered.

In practice, she asks about the fund using the name she has. If that name is ambiguous, she gets candidates back, checks them with her colleague, and selects both the fund and the share class. The lookup continues from her selection.